Verifying the signatures on webhooks is a task for Zoom apps built on the Chatbot API, and it relies on a value Zoom shows in the app's settings. The Zoom plugin's Team Chat setup guide, in Anthropic's knowledge-work-plugins repository, says to open Features and then Team Chat Subscriptions to get it. The value listed there for this purpose is the Secret Token.